**Checkpoint format in the Access Transparency transparency log**

A checkpoint from the Compliance API's Access Transparency transparency log (beta) is a C2SP signed note served as `text/plain`. Its body lines are the origin (`axt.anthropic.com/<organization UUID>`), the tree size in decimal and the base64 root hash. A blank line follows, then one signature line for each key that signed. Every signature line begins with an em dash (U+2014), names the origin and finishes with a base64 value. This example uses illustrative values and one signature line:

```text
axt.anthropic.com/25f6429a-3293-49bf-afed-cb312911554b
1207
C6C4HzGRqDNlbu54LWCvpDX0NcB5DRTmLcjM4u5vWUI=

— axt.anthropic.com/25f6429a-3293-49bf-afed-cb312911554b q83vATBFAiEAvL8m…(base64)…
```